For a development setup where your own app receives the Zoom OAuth callback and trades the authorization code for tokens automatically, a tunnel can give a local callback server a public redirect URL:

```text
https://your-subdomain.ngrok.app/oauth/zoom/callback
```

Two things have to run, the local server and the tunnel, and a local service becomes reachable from the internet, which is why the callback should stay narrow and temporary. The tool is `ngrok`, and the Zoom plugin's OAuth guide rates it as the option that best matches the real OAuth flow.